Error handling for workflow runs in the Claude Managed Agents beta should allow for seeing one error twice. With dynamic workflows turned on, a run that ends in error receives `workflow_run.error` first, and the event ending the run comes afterward with the same error. That closing event is `workflow_run.status_ended`. To learn how any run finished, read the `type` inside its `result`, spelled `Type` and `Result` in C# and Go.